**Q: I pulled a federation issuer into Terraform hoping to monitor key fetching, but `poll_status` is null. What is it supposed to show, and why might it be empty?**

In the Anthropic Terraform provider's `anthropic_federation_issuer` data source, `poll_status` gives the live state of Anthropic's JWKS polling for the issuer, that is, the fetching of its JSON Web Key Set. It is populated on both single-issuer retrieval and list responses, and that includes archived issuers.

A null value is typical in three situations. Inline-key issuers have no polling, so they normally show null. The attribute is also typically null when poll status is temporarily unavailable, or when polling has not started yet.